Two editors at a trade magazine disagree about how talkative Claude should be. Dana, who runs the fact-checking channel, wants it to respond to a narrow set of requests and nothing else. Luis, who runs the story ideas channel, would welcome any helpful remark.

Claude Tag can serve both of them, because the people using a channel decide how proactive Claude is there, meaning how readily it replies without an @-mention. There are two ways to set this. One is to give Claude a job in the channel that says which messages to pick up. The other is simply to tell it to chime in whenever it has something useful.

Dana writes a job for her channel that lists the kinds of messages Claude should take. Luis tells Claude, in his own channel, to contribute whenever it can add something of use.